"What do I need from you before Monday?" a freelance developer asks the owner of a vinyl record shop, who has hired her to build an agent that rewrites catalog listings over several hours. She wants to send one message and not three follow-ups.

For Claude Managed Agents, which is in beta, the list has three items. First come credentials, either for the Claude API or for a cloud platform that offers Managed Agents: Amazon Bedrock, Claude Platform on AWS, or Claude Models on Google Cloud (Anthropic managed). Second, each request to a Managed Agents endpoint needs a beta header, `managed-agents-2026-04-01`, which the SDK and the `ant` CLI add for her. Third, if sessions will run in cloud or self-hosted sandboxes, the shop's organization must be one without HIPAA readiness enabled.